# Worked example: a web session while developing the MCP Inspector

A contributor is editing the MCP Inspector's web client. She tests it against a local server that has its own `--config` flag, and she runs a tunnel so that MCP servers can deliver Events webhooks to her machine. She launches it like this:

```bash
MCP_AUTO_OPEN_ENABLED=false MCP_DEBUG=1 \
  mcp-inspector --web --dev \
  --webhook-public-address https://tunnel.example.com \
  node build/index.js -- --config /etc/myserver.conf --verbose
```

`--dev` comes first among the client's flags. It is web-only and makes the Inspector run the Vite dev server where it would normally serve the pre-built bundle.

`--webhook-public-address`, another web-only flag, gives the public base URL at which servers reach the Events webhook receiver. Her value does not end in `/webhooks/events`, so the Inspector adds it, producing `https://tunnel.example.com/webhooks/events`. If her shell also exports `MCP_WEBHOOK_PUBLIC_ADDRESS`, the flag takes priority.

The bare `--` sends `--config /etc/myserver.conf --verbose` to `node build/index.js`. The web and TUI clients both pass on whatever follows the separator. Had she left it out, the Inspector would have claimed `--config` as its read-only session flag.

She already has a browser tab ready, so she sets `MCP_AUTO_OPEN_ENABLED=false`, which never opens a browser. Left unset, the variable lets the web client open its UI at launch. The CLI and the `mcpdo` connection client read it too, while the TUI does not.

Finally, `MCP_DEBUG=1` asks the launcher to append the error stack if the web client fails at the top level. `DEBUG` has the same effect and still serves as the namespace filter for the npm `debug` package. A leftover `DEBUG=0` is harmless, because `0`, `false` and empty all count as off.